`user.define_outcome` gets different treatment depending on when it is sent to a Claude Managed Agents (beta) session with async tools. Sent while the session is `running`, the event waits until the turn ends. Sent at `requires_action`, it gets a 400 error. An outcome evaluation follows the same timing as the first case, since it also waits for the turn to end.